**`tests/register.test.ts` in agents-md: the loading cases**

`tests/register.test.ts` is the test file of agents-md, the Claude Code mod that loads `AGENTS.md`, and it covers the default mode `claude-md-or-agents-md`. It checks three loading cases. A project with `AGENTS.md` alone gets it as a project instruction file, with one debug-log line naming it and nothing in the transcript. A project with a `CLAUDE.md` of its own is left to the engine without a walk, the directory search for instruction files. A failed walk leaves the context as it was handed to the plugin.